**What does an error from Zoom's GraphQL API actually look like? I want to know which fields I can read.**

The partner-built Zoom plugin's GraphQL reference shows this sample response body for the beta API:

```json
{
  "data": null,
  "errors": [
    {
      "message": "User not found",
      "locations": [{ "line": 2, "column": 3 }],
      "path": ["user"],
      "extensions": {
        "code": "NOT_FOUND"
      }
    }
  ]
}
```

Here `data` is `null`, and the single entry in `errors` has four parts. The `message` is readable text, `locations` gives a line and a column, `path` names `user`, and `extensions.code` holds the code `NOT_FOUND`. The plugin says that Zoom GraphQL always returns HTTP 200, so this body is where a failure shows up.